Lifting a cost cap temporarily and restoring it later does not work on a Claude Managed Agents (beta) session. Removal is one-way, so the cap cannot come back. The same holds for a session that never had a cap: none can be attached after creation. A developer who needs extra headroom while keeping a limit raises the amount instead, in cents ("500" is $5) and above the list cost already consumed. These rules govern the `budget` field of UpdateSession (`POST /v1/sessions/{session_id}`), where `null` is the value that removes the cap.